**Wine notes from a single taster**

A wine-subscription service holds twenty thousand tasting notes, nearly all written by one founder with strong likes and dislikes. A product manager asks what would happen if a language model were trained some more on them.

The process is called fine-tuning, meaning further training of an already pretrained language model using additional data. The model begins to represent and mimic the patterns and characteristics of that dataset, which is why fine-tuning can adapt a model to a specific domain, task or writing style.

The same mechanism is the pitfall. Fine-tuning data can affect a model's performance and biases, so the notes themselves and their likely impact both need careful consideration beforehand. For a team building on Claude, there is also a practical limit: the Claude API does not currently offer fine-tuning, and interested teams should ask their Anthropic contact.